Telling a real wait from a dead end in a self-hosted Claude Managed Agents session comes down to listing unanswered calls. A real wait has a tool or MCP tool call whose permission evaluated to `ask`, or a custom tool call. These arrive as `agent.tool_use`, `agent.mcp_tool_use` and `agent.custom_tool_use`. An empty list at a `requires_action` idle (`stop_reason.type` on `session.status_idle`) points to a failed work item, so report it and do not loop on `continue` indefinitely.